Auto-reload is a Claude Console billing feature for organizations that pay for the Claude API with prepaid usage credits. It purchases additional credits automatically when the credit balance falls below a threshold, and the organization sets that threshold itself. Auto-reload is turned on, changed and turned off in the Credit balance section of the Console's Billing page.